The Warp team has separate advice for self-improving agents whose domain isn't verifiable. It recommends leaning on deterministic evals against golden outputs wherever those exist. Where human feedback has to be used, Warp says to restrict it to domain experts, adding "don't open the floodgates." Warp is the AI-powered terminal and agentic development environment that builds on the Claude Platform.